**The phase rhythm in On-Call Kit setup**

Anthropic's On-Call Kit (anthropics/oncall-kit) gives all five of its setup phases an identical rhythm in three parts. First comes a four-line briefing covering what happens, how long it takes, what changes, and what the gate will ask; the gate is the sign-off point at the phase's end. The work itself comes second. Third is a hard stop for the human's sign-off. The kit's README sums it up this way: "Nothing rolls into the next phase on momentum."